Omnisend MCP is a listing in the Claude marketplace, found at claude.com/marketplace/plugins/omnisend-mcp. Its tagline reads "Build, analyze, and improve your Omnisend marketing", which names the three kinds of work it is meant for. The listing carries an "Add to Claude" link and presents Omnisend MCP as a way to do that marketing work from within Claude.